**Questions from a team that calls Claude from both Go and Rust**

*Where can we see working code for each SDK?*

Both GitHub repositories have it. `anthropic-sdk-go` and `anthropic-sdk-rust`, like all the other Anthropic SDK repositories, keep an `examples/` directory, and the programs in it can be run.

*We want refusal fallbacks in both services. Are there samples for that?*

For Go there are. Refusal fallback (the `fallbacks` examples) is demonstrated under `examples/` in the Python, TypeScript, Java, Go, Ruby, C# and PHP repositories. Those samples show three things: how middleware is registered on the client side, how fallback state is handled, and how the server-side `fallbacks` parameter is used. Rust is the one exception. Its `examples/` directory exists and holds runnable programs, but the refusal-fallback programs are not among them.

*A colleague already has the Python fallback sample open. Can we port it to Go?*

Open the Go sample instead. Exact syntax is a per-language matter, and the program in a language's own repository is the reference for it. Translating another language's example means guessing at names and shapes that the Go example already spells out.

*Why did our search of the Rust repository for a fallback sample come up empty?*

The search was not at fault, since the Rust repository does not ship one. When you estimate the work, count on a ready-made refusal-fallback example for the Go service and on none for the Rust service.

The two repositories are at `https://github.com/anthropics/anthropic-sdk-go` and `https://github.com/anthropics/anthropic-sdk-rust`.